**Q: The sample size calculation worked last week but failed today. The old `waypoints/02_sample_size_calculation.json` is still there, so Claude can reuse it, can't it?**

It is told not to. When the calculation was not performed, Anthropic's clinical-trial-protocol skill (life-sciences repository) instructs Claude to ignore a `waypoints/02_sample_size_calculation.json` left from an earlier run. Wherever later instructions would use the calculation results or that file, Claude uses the enrollment target from similar trials instead. Wherever they would report the calculation as completed or the file as created, Claude says the calculation was not performed. It also sets `sample_size_calculated` to false.